**Q: I'm not much of a coder. I assume I'd still have to write SQL or API requests to get anything out of Kpler through Claude, right?**

That assumption is mistaken. With the Kpler MCP connector, listed in the Claude marketplace, you put your question to Claude in plain English instead of writing API calls or SQL. The connector gives Claude read-only access to Kpler's maritime and commodities intelligence through a set of named tools, such as `kpler_get_port_calls_v1` and `kpler_get_flows`. A question about port calls or trade flows can be typed as an ordinary sentence, with no query language or request syntax on your side.